**Q: Checking my understanding: in the claude-for-legal claim-chart templates, a release defense depends partly on whether the person who signed had authority. True?**

True. Execution by a party with authority is the last of four baseline elements that the claim-chart skill's element templates, in Anthropic's claude-for-legal repository, give for the defense of release. The full list:

1. There is a valid release agreement.
2. It covers the claims at issue.
3. It is supported by consideration, which the template qualifies with "generally."
4. It was executed by a party with authority.

The templates present these elements as a baseline for the litigation-legal plugin, and the jurisdiction's controlling pattern jury instruction or statute overrides them where they differ.